**Q: I opened Claude Code in the riv2025-long-horizon-coding-agent-demo repo and typed "hi". Is it supposed to launch into a setup walkthrough?**

Yes, that is the intended behavior. The CLAUDE.md file in anthropics/riv2025-long-horizon-coding-agent-demo gives context to Claude Code sessions working on the repository, and it includes an onboarding flow. Claude Code is told to run that flow when the first message is a greeting such as "hi" or "hello", or is "help", "get started", "setup" or "how do I use this". Any other opening message that names no concrete task also triggers it. If you arrive with a specific task, the file tells Claude Code to skip onboarding entirely. The repository was built for the AWS re:Invent 2025 demo and is now archived and no longer maintained.